**Q: What happens behind the scenes after I pick a slash command like "format" in the MCP client CLI from Claude Academy's Vertex AI course?**

Four steps follow once you've selected the prompt and chosen values for its required arguments in that example client:

1. The system retrieves the prompt from the Model Context Protocol (MCP) server with your arguments interpolated, meaning already inserted into the prompt text.
2. It sends the complete prompt to Claude.
3. Claude executes whatever tool calls are necessary to fulfill the request.
4. The formatted result is returned.

With the "format" prompt, which rewrites a document in Markdown, the argument is the document you selected, and the result is that document in its new format.